`claim`, `evidence` and `severity` are the three required fields of each item in the `findings` array of `report_findings`. That custom tool is how subagents (parallel agents, each handling one subtask) return results in Anthropic's orchestration mode example for the Claude API, written with the Python SDK and `claude-opus-5-6`. `claim` states the finding in one sentence, `evidence` records the file, line or command output that verified it, and `severity` rates it.

```python
"items": {
    "type": "object",
    "properties": {
        "claim": {"type": "string", "description": "The finding, one sentence"},
        "evidence": {
            "type": "string",
            "description": "How it was verified (file, line, or command output)",
        },
        "severity": {"type": "string", "enum": ["high", "medium", "low", "info"]},
    },
    "required": ["claim", "evidence", "severity"],
}
```